Codebase Exploration is Phase 2 of the `/feature-dev` workflow in Anthropic's Feature Development Plugin. Its goal is an understanding of the relevant existing code and patterns. The phase launches 2-3 `code-explorer` agents, the plugin's specialized agents for studying a codebase, and runs them in parallel. Each agent looks at a different aspect of the project, such as similar features, architecture or UI patterns.